# Troubleshooting: an asynchronous Java batch listing never reports success or failure

**Observation.** An application lists Claude API message batches with the asynchronous client of the Anthropic Java SDK. Batches are printed, yet the log never shows whether the listing finished or broke partway.

```java
CompletableFuture<BatchListPageAsync> pageFuture = client.async().messages().batches().list();

pageFuture.thenAccept(page -> page.autoPager().subscribe(batch -> {
    IO.println(batch);
}));
```

**Explanation.** On the asynchronous client, `autoPager()` returns a `com.anthropic.core.http.AsyncStreamResponse`. The lambda given to `subscribe` receives items and has no place for an error or an end signal.

**Fix A: subscribe with a handler.** `onNext` is called with each batch. `onComplete` receives an `Optional<Throwable>` that is present after a failure and empty once the items have run out.

```java
pageFuture.thenAccept(page -> page.autoPager().subscribe(new AsyncStreamResponse.Handler<>() {
    @Override
    public void onNext(MessageBatch batch) {
        IO.println(batch);
    }

    @Override
    public void onComplete(Optional<Throwable> error) {
        IO.println(error.isPresent() ? "Listing failed" : "Listing finished");
    }
}));
```

**Fix B: keep the lambda and attach a future.** `onCompleteFuture()` follows `subscribe`, and the outcome is read in `whenComplete`.

```java
pageFuture.thenAccept(page -> page.autoPager()
    .subscribe(batch -> {
        IO.println(batch);
    })
    .onCompleteFuture()
    .whenComplete((unused, error) -> {
        IO.println(error != null ? "Listing failed" : "Listing finished");
    }));
```

The failure test differs between the fixes: the handler checks `error.isPresent()`, while the future callback checks for a non-null `error`. `BatchListPageAsync` and `MessageBatch` are imported from `com.anthropic.models.messages.batches`.